**Q:** How do I get my projects from the Claude Science desktop app into Claude?

**A:** Use the computer where you ran the standalone Claude Science app:

1. Quit the app if it's open. Closing its window isn't enough.
2. Open claude.ai/move-claude-science, and check that you're signed in to the Claude account and organization that should receive the work.
3. Follow the steps to choose the **orgs** folder inside your Claude Science folder.
4. Choose the projects to add, and review what comes with them.

This uploads a copy to your Claude account and leaves the originals where they are. On Team and Enterprise, your admin may need to allow it first, or it may not be available yet. Organizations with HIPAA compliance enabled can't add work after March 31, 2027.